A hobbyist songwriter spoke an idea for a chorus into Claude for Android last week, half singing it. Today he scrolls back through the chat hoping to replay his own voice and recover the melody. He finds the words, but no audio.

That is how dictation on Claude Mobile works by default. Dictation turns speech into a written prompt in Claude for iOS or Android, and once the speech has been converted to text, Anthropic deletes the audio recording. The prompt itself is saved as text in his chat history, which is why the lyrics are still there. On Free, Pro, Max, and Ultra plans a user can choose to share dictation recordings with Anthropic, but the purpose of sharing is to help improve dictation and voice mode. A melody he wants to keep should be recorded separately.